An operations associate spends his mornings looking up company filings and background on contacts, and his afternoons sorting customer comments by hand. He asks whether any company has automated both chores. Anthropic's case study on Clay, a sales outreach platform, lists them among Clay's internal uses of Claude. For data collection, Clay combined Claude with Claygent, its AI research agent, to automatically gather 10-K URLs, LinkedIn profile summaries and contact research covering podcasts, events and panels. The case study says this saved hundreds of hours. For feedback insights, Clay used Claude to categorize and tag feedback for product analysis.